**Search that looks at term counts instead of meaning**

When a question mixes everyday words with one specific term, as in "What happened with INC-2023-Q4-011?", a useful exact-match search lets the rare term dominate and disregards common words that contribute nothing to the search. It bases its ranking on how frequently terms occur, not on what a passage means. These traits describe BM25 (Best Match 25), which Claude Academy's "Building with the Claude API" course uses for lexical search in RAG (retrieval-augmented generation) pipelines.